Seven query types guide how Anthropic's enterprise-search plugin chooses a way to search. Asking "What did we decide about X?" counts as Decision, and "What's the status of Project Y?" counts as Status. "Where's the spec for Z?" is a Document query, while "Who's working on X?" is a Person query. The remaining three are Factual ("What's our policy on X?"), Temporal ("When did X happen?") and Exploratory ("What do we know about X?"). This classification is the first step of query decomposition in the plugin's search-strategy skill.